**From required accuracy to the cheapest model that meets it**

Suppose you have a working prompt and want the least expensive Claude model that is still accurate enough. Begin by settling how accurate the model has to be. Next, score every candidate on an identical set of cases, meaning inputs paired with expected answers. Cost enters third, when you calculate the price of a single call, and fourth, when you compare candidates by cost per completed task. Last, choose the model that delivers the required accuracy for the least money. This five-step sequence is the model-selection method taught in Claude Academy.